**Retesting a thinking setting after an upgrade**

Quality, token use, and cost per task are the figures to compare when moving a workload from Claude Opus 5.5 to Claude Opus 5.6. The reason to measure again is that the same level name, such as `medium`, produces a different amount of thinking on each model. Run your real tasks at multiple levels and include `low` in the test. The setting being calibrated is effort, the `output_config.effort` parameter of the Claude API.